**What does a refresh token actually buy me in Sign in with Claude, and can it be cut off?**

It lets your app obtain a new ID token without sending the user back to Claude to sign in again. To receive one, turn on **Offline access** on the app's **Permissions** tab and add `offline_access` to the `scope` of the authorization request.

As for ending it, the refresh token belongs to a sign-in connection, and both sides can end that connection: you as the developer, or the user. Design your app with the understanding that the user holds that control too. Since signing in with Claude is a Beta Service, refresh behavior can change while the beta runs.